**"I grepped my repo and found no temperature. Done?"**

*Searched our whole codebase for sampling settings, zero hits. We call Claude Opus 4.6 through an agent framework. Safe to say the output stays watermarked?*

Not yet. A search of your own code only shows what you set, and a framework or client library might add `temperature`, `top_p`, or `top_k` to the request on your behalf. On Claude Opus 4.6, a non-default value for any of those sampling parameters means the output might not carry Anthropic's text watermark, whichever layer put it there.

Look at the framework's settings and the request body it sends, and remove any of the three. This pitfall also affects Claude Sonnet 4.6, Claude Opus 4.5, Claude Sonnet 4.5, Claude Haiku 4.5, and Claude Opus 3.